Marek, a backend developer, keeps seeing Claude Code refuse to write to his team's cloud bucket. He works in auto mode, where a classifier reviews tool calls in place of routine permission prompts and by default trusts only the working directory and the current repo's configured remotes. Describing the team's infrastructure by hand is a chore he keeps postponing.

The `/auto-mode-setup` command does the first pass for him. It drafts `autoMode.environment` entries (the prose list of trusted repos, buckets, and domains), and sometimes rule entries too, from his project and his recent sessions in it. Accepting the draft writes it to `~/.claude/settings.json`. He then checks the result in his shell:

```
claude auto-mode config
```

Pro, Max, Ultra, and Team plans need v2.1.228 or later (v2.1.233 on native Windows). Enterprise plans and Claude Console API keys need v2.1.283 or later.